**"Sectioning" in parallel AI workflows: any examples?**

Sectioning is an approach to parallelization in which separate model calls each handle a different part of the work at the same time. Anthropic's "Building Effective AI Agents" guide offers two examples. The first is implementing guardrails, where one model processes user queries while another model screens for inappropriate content. The second is automating evaluations, where each call evaluates a different aspect of model performance. In both cases a single call is responsible for a single concern, either answering, screening, or judging one aspect.